A property manager's developer has a function that fetches a floor-plan picture and a lease file for any apartment. His Claude Agent SDK agent currently receives only a sentence describing them, because he assumed that a function could hand back nothing but text.

Custom tools in the Claude Agent SDK can return more. The handler, which is the async function that runs when Claude calls the tool, returns a required `content` array of result blocks. Each block has a `type`, and five values are allowed:

- `"text"`
- `"image"`
- `"audio"`
- `"resource"`
- `"resource_link"`

To return images or files, he uses `image` or `resource` blocks. The floor plan fits an `image` block and the lease file fits a `resource` block. Plain wording stays in a text block such as `{ type: "text", text: "Floor plan for unit 4B" }`.